**Does EFS pass down the line? Say an agency buys our Claude-based tool and then uses it to serve Claude to its own clients.**

It doesn't reach those clients. When you offer Enterprise Frontier Safeguards (EFS), the beta feature that lets eligible customers use supported Claude models with safety data in a bucket you or they hold, it extends to your own customers. If one of those customers serves Claude to customers of its own, that second tier can't get EFS through you. In your example, the agency is your customer and may get EFS through your platform, subject to eligibility where that's required. The agency's clients can't get it by way of your platform.